Say you want Claude to add or multiply two numbers using your own Ruby code. The arithmetic belongs in a `call(expr)` method, where inputs are available as `expr.lhs`, `expr.rhs` and `expr.operator`. In the Anthropic Ruby SDK, that method lives in a subclass of `Anthropic::BaseTool`, whose `input_schema` declaration names an `Anthropic::BaseModel` subclass describing those inputs.

```ruby
class CalculatorInput < Anthropic::BaseModel
  required :lhs, Float
  required :rhs, Float
  required :operator, Anthropic::InputSchema::EnumOf[:+, :*]
end

class Calculator < Anthropic::BaseTool
  input_schema CalculatorInput

  def call(expr)
    case expr.operator
    when :+ then expr.lhs + expr.rhs
    when :* then expr.lhs * expr.rhs
    else raise ArgumentError, "Unsupported operator: #{expr.operator}"
    end
  end
end
```